# The runner alerts for a Claude Code self-hosted environment

A self-hosted environment lets Claude Code cloud sessions execute on your own hosts. The feature is in public beta on Team and Enterprise plans. The process that executes sessions is the runner, and the optional process that starts runners as sessions queue is the orchestrator. Anthropic supplies sample Prometheus alert rules in two groups that match those processes: `claude-code-self-hosted-runner` and `claude-code-self-hosted-orchestrator`. Both groups are a starting point, and you are expected to tune their thresholds for your fleet size and SLOs.

The runner group has five rules, which answer three questions.

**Is the runner polling?** `ClaudeRunnerPollStale` warns when a runner has gone more than 60 seconds without polling. `ClaudeRunnerPollErrors` warns when its PollWork calls fail. Each condition must hold for two minutes.

**Are sessions starting?** `ClaudeRunnerInitErrorsHigh` covers sessions that fail before init, from the checkout hook, git, a token, or a pre-init crash. `ClaudeRunnerSessionStartHookErrors` covers failing SessionStart hooks. Both are warnings that sum by namespace.

**Is the fleet uniform?** `ClaudeRunnerVersionDrift` reports runners on mixed versions. It is the only one of the five with info severity, and it waits 30 minutes.

```yaml
- alert: ClaudeRunnerPollStale
  expr: claude_code_self_hosted_runner_last_poll_age_seconds > 60
  for: 2m
- alert: ClaudeRunnerPollErrors
  expr: sum by (pod) (rate(claude_code_self_hosted_runner_poll_errors_total[5m])) > 0
  for: 2m
- alert: ClaudeRunnerInitErrorsHigh
  expr: sum by (namespace) (increase(claude_code_self_hosted_runner_session_init_errors_total[10m])) > 3
  for: 5m
- alert: ClaudeRunnerSessionStartHookErrors
  expr: sum by (namespace) (increase(claude_code_self_hosted_runner_session_start_hook_errors_total[10m])) > 3
  for: 5m
- alert: ClaudeRunnerVersionDrift
  expr: count(count by (version) (claude_code_self_hosted_runner_info)) > 1
  for: 30m
```